A teammate on a real-estate listing generator announced that the Claude model they wanted "isn't on AWS," after scanning a single list of models and not finding it. The conclusion came too early. Amazon Bedrock has two endpoints for Claude: `bedrock-mantle`, which serves the Messages API at `/anthropic/v1/messages`, and `bedrock-runtime`, which serves the `InvokeModel` and `Converse` APIs. Their model lineups are not identical, so a model absent from `bedrock-mantle` may be available on `bedrock-runtime`. Claude Fable 5.2 and Claude Mythos 5.2 are examples, since both are served on `bedrock-runtime` only. To settle the question for any model, open "Endpoint availability by models" in the AWS documentation, which shows the endpoint that serves each one.